**`TaskList` output in the TypeScript Agent SDK**

`TaskList` returns a snapshot of all tasks in the current list as a `tasks` array. Each item has `id`, `subject`, `status`, `blockedBy` and an optional `owner`. The items lack the `description` and `blocks` fields that `TaskGet` returns. In Claude Code v2.1.268 and later (SDK v0.3.268 and later), `TaskList` is on by default only for Claude Opus 4.7, Claude Sonnet 4.6, Claude Haiku 4.5 and earlier models, and others must opt in.

```typescript
type TaskListOutput = {
  tasks: Array<{
    id: string;
    subject: string;
    status: "pending" | "in_progress" | "completed";
    owner?: string;
    blockedBy: string[];
  }>;
};
```